**My resume request paused again. Bug?**

*I thought one resume with the token would always finish the turn, but the second response paused as well.*

That's normal for Resumable Messages, the Claude API beta that lets one assistant turn span several requests. A resuming request is itself able to pause. When the total output is large relative to `max_tokens` or the server timeout, the turn may need several resuming requests.

Write it as a loop. Each time the turn pauses again, add the newly completed blocks to the ones you already send in the assistant message, and pass the new resumption token in `resumption`. Incomplete blocks stay out, since the API replays them. A `stop_reason` of `end_turn` tells you that the turn has finished.